Last week, a chocolate manufacturer's developer registered an application by hand with the company's identity provider, set its callback URL to `https://claude.ai/api/mcp/auth_callback`, and wrote down the client ID. Now the values for the recipe-database MCP server are being collected, and one field labeled optional raises a doubt: fill it in anyway, just in case?

The server is reached through an MCP tunnel in Claude Enterprise with **Tunnel OAuth configuration**, a connector setting that holds the OAuth URLs. There, **Registration endpoint (optional)** follows the choice of OAuth client. With your own OAuth client, as here, it must be blank, and the Owner enters the client ID instead.

Had the manufacturer used dynamic client registration, the field would be required. It would then hold the same kind of URL as **Token endpoint**, for example `https://auth.abc123.tunnel.anthropic.com/oauth/register`.